Reviewing a pull request for a real-estate listing assistant, a developer notices that a teammate has added a Terraform plugin for managing Claude resources. Its name mentions Anthropic, but the publisher part of the address isn't `anthropics`. The teammate says it came up in a search and seems to work.

The change should be rejected. Only `anthropics/anthropic` is the official Anthropic Terraform provider. A Terraform provider runs with the credentials of whoever runs Terraform, so a look-alike would execute with the team's access. The fix is to use the exact official address:

```hcl
terraform {
  required_providers {
    anthropic = {
      source  = "anthropics/anthropic"
      version = "~> 0.3.0"
    }
  }
}
```

The official provider is in beta, and the version shown should be replaced with the newest minor version on the Terraform Registry.